`get-caller-identity`, run as an `aws sts` command in the AWS CLI, verifies that the configured AWS credentials work:

```bash
aws sts get-caller-identity
```

It is step three of three in the AWS CLI setup for Claude on Amazon Bedrock's `bedrock-runtime` endpoint. The two steps ahead of it are installing AWS CLI `2.13.23` or newer and configuring credentials.